**What's the quickest way to make my first skill for Claude Cowork?**

Build it with Claude, which is the fastest route. A skill is a reusable playbook that teaches Claude how you want a specific kind of work done, and Claude can help you put one together in conversation. Start a new conversation, select Cowork if you see that option, and write something along these lines:

> I want to build a skill for [the recurring process you're tired of re-explaining]. Walk me through what you need to know.

Replace the bracketed part with your own process. The wording doesn't have to match exactly, and Claude will follow up with a few questions.